A CI pipeline or a restricted environment often needs Claude Code to stay within a list of actions decided beforehand. The permission mode built for that job is `dontAsk`, which denies calls that would need a prompt instead of asking (a mod you installed may still approve some). Running `claude --permission-mode dontAsk` launches it. If you see `⏵⏵ don't ask on` in the Claude Code status bar, the session is in this mode.